**`admin.billing_group_tag` (Claude apps gateway)**

`billing_group_tag` is an optional field in the `admin` block of `gateway.yaml`, the file that configures a Claude apps gateway. Its value is a short label, such as `team`, and setting it turns on logging spend by group. The field requires v2.1.327 or later.

```yaml
admin:
  billing_group_tag: team
```